**Half right counted as wrong in the recorded RAG evaluation**

Getting one of two key points was not enough to pass. A generated answer on the advantages of Claude for Sheets identified parallel evaluation, but it described an integrated workflow where the reference Correct Answer cited office tasks such as survey analysis and online data processing. Claude 3.5 Sonnet, grading as the LLM judge, acknowledged the partial match and still rejected the answer, since its verdict had just two possible values. This happened in the recorded end-to-end evaluation of Anthropic's Claude Cookbook guide on retrieval augmented generation (July 2, 2024), where the outcome was written as `<is_correct>false</is_correct>`.